An engineer at a retail chain is designing a warehouse table for a nightly snapshot of every Claude add-on the company has. He needs to know which columns to create and how to continue past the first batch.

The Plugins API for Claude Enterprise organizations answers `GET /v1/organizations/plugins` with a `data` array of plugin objects and a `next_page` cursor, a string such as `page_xK9f2LqT7vNw3pRzBd8sHy`. A plugin is a package that extends Claude for members. Each object gives him these fields to map:

- Identity: `type` (the value `"plugin"`), `id` (starting with `plugin_`), `name`, `display_name`, `description`.
- Versions: `served_version_id`, `served_version_pinned`, `latest_version_id`, `manifest_version`.
- Origin: `owner`, `marketplace_id`, `created_by`.
- Installation: `organization_installation_preference`, `organization_installation_preference_inherited`.
- Contents: `content_scan`, `components`, `reach`.
- Timestamps: `created_at`, `updated_at`.

Some fields are nested: in a sample response `owner` is `{ "type": "organization" }` and `components` is an array. The Python SDK fetches later pages automatically when he iterates over `client.organization.plugins.list`.